**Headers for calling Claude's IP allowlist endpoints over raw HTTP?**

Beyond your credential, two headers are mandatory on every request. One is `anthropic-version`. The other is the beta header, because the IP allowlist part of the Admin API is a beta feature:

```
anthropic-beta: admin-ip-allowlist-2026-10-22
```

That applies equally to reads and writes of `/v1/organizations/ip_allowlist`. You only need to set the beta header yourself when you build the HTTP request by hand. The SDK and the `ant` CLI attach it on your behalf, so this Python SDK call has no beta argument:

```python
client = anthropic.Anthropic()
allowlist = client.beta.organization.ip_allowlist.retrieve()
```